The FiftyOne plugin in the Claude plugin marketplace includes development skills aimed at people building on FiftyOne, Voxel51's open-source platform. These skills help scaffold custom FiftyOne plugins with operators and panels, build UIs with the VOODO design system, and generate Jupyter notebooks. They also enforce FiftyOne code style conventions and help troubleshoot common issues such as persistence, connections and performance.